`device_verify` is the Claude apps gateway rate limit on sign-in code submissions, and it is what stops someone from guessing another developer's code. Raise it only as far as the rollout estimate requires. Guessing remains impractical even at 1,000 submissions per 10 minutes, because each code is 8 characters from a 20-character alphabet and expires after 10 minutes. That level is configured as follows:

```yaml
rate_limits:
  device_verify: { max: 1000, window_seconds: 600 }
```